**Q: We moved our airline fare-rules manual behind a lookup tool, and eval accuracy fell on the edge cases. Did we do it wrong?**

You hit one of the two exceptions. Putting a large reference document behind a tool or skill, so Claude retrieves sections on demand, is the usual way to stop sending it in every Claude API prompt. It should be skipped when the eval shows misses on cases that hinge on rules the model now has to go looking for, which describes your result. The other exception is when most calls consult most of the document anyway, because a document in the cached prefix (the stable start of the prompt that prompt caching reuses) is cheap. Put the manual back inline and cache it.